**Q: If we want monthly invoices and custom rate limits on Claude Platform, we have to talk to Anthropic's sales team, correct?**

Correct: Anthropic lists both under the extra support that Claude Platform customers get by contacting its sales team. That route offers five things: Anthropic-supported onboarding, custom rate limits, billing via monthly invoices, prompting support and deployment support. Anthropic aims it at customers who need custom rate limits or hands-on help with building on the Claude API. The build-on-your-own route handles the same areas differently, with automatically increasing rate limits, pay-as-you-go pricing, self-serve deployment through the Claude Console, and prompting guides and developer docs.